Samuel looks after three hundred developer machines, a mix of macOS, Linux and Windows. Emailing everyone instructions to export a variable, so that Claude Code starts through the company's launcher script, has produced patchy results.

Claude Code managed settings can deliver the `env` block, which holds environment variables, across a fleet. Samuel puts `CLAUDE_CODE_PROCESS_WRAPPER` in that block, set to the launcher's absolute path, such as `/opt/corp/launcher`. Machines need Claude Code v2.1.208 or later, since earlier versions ignore the variable.

A running background service and open sessions keep launching unwrapped processes until restarted. The first session started after the push retires a leftover unwrapped on-demand service automatically.

Windows is the exception. The variable is ignored there, every process starts unwrapped and keeps working, and the only signal is a warning in the debug log. Samuel should count his Windows machines as unwrapped when planning the rollout.